From a quick lookup of a single ticker to financial analysis that runs over many steps, one Claude marketplace entry says its plugin is meant for the full range. The intended uses it names are valuation modeling, portfolio analysis, agentic workflows and quantitative research. That description comes from the listing for the Alpha Vantage MCP Server.